**We've been piling more and more into our append-system-prompt text for Claude Code. Any downside besides tokens?**

Yes, adherence suffers. Anthropic warns that appending the system prompt has diminishing returns: generally, the more instructions you supply this way, the less strictly Claude follows them, and the effect is worse if any of them contradict each other. Anthropic says the `append-system-prompt` flag, which adds text to Claude Code's original system prompt, works best for specific coding standards, output formatting or domain-specific knowledge. Trimming your text to those uses and removing conflicting lines addresses the warning.